Editors at a cookbook publisher store their Claude skills in a `playbooks/` folder and list that path under `skills` in the plugin manifest. They assumed a custom folder would be checked loosely, and one `SKILL.md` there has only a heading and body text. The upload fails.

In the Claude Enterprise Plugins API, the skill rules reach both `skills/` and every path that `.claude-plugin/plugin.json` lists under `skills`. Each `SKILL.md` needs valid YAML frontmatter that gives a `name` and a `description`:

```yaml
---
name: recipe-scaling
description: Converts recipe quantities between serving sizes.
---
```

Neither value may contain XML tags such as `<example>`. Names must also be unique among the plugin's skills, so a `recipe-scaling` skill in `playbooks/` cannot coexist with another of that name in `skills/`. Breaking one of these rules gets a `400`, and no plugin or version is stored.